# Design note: network rules for Claude Code behind an LLM gateway

**Context.** Developers set `ANTHROPIC_BASE_URL` to our LLM gateway, the proxy between Claude Code and the model provider. Direct egress is blocked, and a web application firewall (WAF) sits in front of the gateway. Not all Claude Code traffic follows the base URL, so the network needs three rules.

**Allow `api.anthropic.com`.** The fast mode availability check goes directly to this host. With the host blocked, inference works but `/fast` prints `Fast mode unavailable due to network connectivity issues`. A skip variable is the alternative to allowlisting.

**Allow `platform.claude.com`.** Claude Code v2.1.359 and later renews a sign-in made without an API key at this host. If it can't reach the host, the user sees `This sign-in renews at https://platform.claude.com, even with ANTHROPIC_BASE_URL set. Allow it on your network`. Versions up to v2.1.358 ask the gateway to renew the sign-in, and a gateway that only serves models can't, which yields `User OAuth refresh failed (HTTP 404)`. Those users should update to v2.1.359 or later. Where the host can't be allowed, or the release channel doesn't have that version yet, a credential that the gateway accepts overrides the sign-in.

**Exempt `/v1/messages` from request-body inspection.** Cross-site-scripting body rules match the source code and XML-style tags in Claude Code prompts. The WAF or a reverse proxy blocks the body before it reaches the gateway, and the developer gets a `403` with an HTML body while gateway logs stay empty. On AWS WAF the managed rule is `CrossSiteScripting_Body`; on nginx with ModSecurity it is the equivalent OWASP CRS body rules.

**Testing.** A short curl request passes these body rules, so validate with a real Claude Code session.